To record that flagged Claude transcripts turned out to involve no misuse, the holder of an Enterprise Frontier Safeguards (EFS) bucket on Amazon Bedrock writes a JSON file with six fields and nothing more. A seventh field would cause the whole response to be dropped. The file carries schema version 1, the ID found in the Case file, a submission timestamp and two empty lists. This is the no-violation Safety Case response:

```json
{
  "schema_version": 1,
  "case_id": "<id from the Case file>",
  "submitted_at": "2026-12-17T19:12:40Z",
  "determination": "no_violation",
  "policy_categories": [],
  "verdicts": []
}
```